**I run my Claude eval loop in a remote session and save the console log when it finishes. Is that enough backing for the scores I report?**

It falls short in two ways. First, in the `/claude-api hillclimb` loop any number you report must land in the recorded `vN/` layout, the per-round directory that holds files such as `results.jsonl` and `summary.json`. A run log alone doesn't qualify. The rule also covers held-out cases that you authored privately, along with their raw results.

Second, a remote session is ephemeral, as is a CI runner. When the session or machine won't last, copy each round's `vN/` to storage that survives it, in addition to writing it locally.